**Q: Agent-written workflows: which API, which platforms?**

The API is Managed Agents. Dynamic workflows, the Claude Managed Agents feature that lets an agent write a program to run many agents and merge their results, are offered through it on three platforms:

- Claude API
- Claude Platform on AWS
- Claude Models on Google Cloud (Anthropic managed)

The status is identical across the three: beta, for all models. None of them offers a generally available version, so plan for beta wherever you deploy, and include the required beta header, `managed-agents-2026-04-01`.